**Need an allowlist of model IDs before my service sets `resumption`. Exact strings, please.**

Fourteen models support Resumable Messages, which is in beta under the `resumption-2026-10-08` header. Grouped by family:

- Fable: `claude-fable-5-2`, `claude-fable-5-1`, `claude-fable-5`
- Mythos: `claude-mythos-5-2`, `claude-mythos-5-1`, `claude-mythos-5`
- Opus: `claude-opus-5-6`, `claude-opus-5-5`, `claude-opus-5`, `claude-opus-4-8`
- Sonnet: `claude-sonnet-5-6`, `claude-sonnet-5-5`, `claude-sonnet-5`
- Haiku: `claude-haiku-5-5`

Match on the full ID and not on the family name. Haiku has just one entry, and `claude-opus-4-8` is the only version 4 model on the list. Any ID that doesn't appear above stays off your allowlist.